**Understanding the model name in a config file**

The new maintainer of a language-tutoring app finds `claude-fable-5` in one configuration file and `anthropic.claude-fable-5` in another. She cannot tell how these strings are formed, or whether a given name points to a fixed version of the model. So far she has left them untouched and hoped for the best.

Both strings are model IDs, the identifiers that select a model on a platform. Claude Fable 5 is `claude-fable-5` on the Claude API, `anthropic.claude-fable-5` on Amazon Bedrock, and `global.anthropic.claude-fable-5` on Amazon Bedrock (bedrock-runtime).

Her broader question belongs to the Claude Platform page titled "Model IDs and versioning", which explains how model IDs, aliases and pinned snapshots work. It is at `https://platform.claude.com/docs/en/about-claude/models/model-ids-and-versions`. She should read it before editing either configuration file, so that she knows which kind of name she is changing.